The concept-map template of the Playground plugin's playground skill assigns a control to each of two decisions about a map's content. A node's knowledge level, meaning how well the user understands that concept, is set with a click-to-cycle button in the sidebar list, which steps through Know → Fuzzy → Unknown. The connection type of an edge is picked with a selector before the edge is drawn. Example types are calls, depends on, contains and reads from.